**Changing a Zoom whiteboard's share setting**

When an integration needs to update the share setting of a Zoom whiteboard, it sends a `PATCH` request to `/whiteboards/{whiteboardId}/share_setting`, with that whiteboard's ID in the path. The Settings tag of the Zoom Whiteboard API contains this one call and nothing else, according to the Zoom plugin's endpoint inventory. Its operation ID is `UpdateAWhiteboardShareSetting`.